**Handing inputs to an agent and collecting its results on your own server**

Picture an agent that needs a data file to analyze and that produces a report you want back afterward. When the agent runs in a session on a self-hosted Claude Managed Agents server, both transfers use one of two routes. The input can enter, and the report can come out, through the working directory of the session's sandbox or through the Files API.